The Summ connector is listed on the Claude marketplace and gives an AI assistant direct access to a user's account at Summ, a crypto tax service. Once the two are linked, the listing says, the user can review crypto transactions, resolve reconciliation issues and check tax reports in plain language. Summ describes the change as working through data "by asking rather than clicking".